**Q: I assumed the arguments to `ant apply` define its full scope. True?**

No, the plan has two more inputs. First, Anthropic's `ant apply` follows references: if the Managed Agents file you pass points to other resource files, those are applied as well, in dependency order, and their IDs are filled in. Second, the plan covers everything already tracked in `claude-lock.json`, the file where `ant apply` records each resource's ID.

Take `ant apply deployments/nightly.md`. When that deployment says `agent: ../agents/summarizer.md`, the agent file comes along, and so does a skill directory that the agent names. A teammate's edit to some other tracked file can appear in the same plan. Preview it first:

```sh
ant apply --dry-run -v deployments/nightly.md
```